**Generation time for the `xlsx` skill**

The Anthropic-managed `xlsx` skill typically needs 1-2 minutes to produce an Excel file that includes charts and formatting, according to the Claude Cookbook Skills tutorial of October 14, 2025, which uses the beta Messages API and defaults to `claude-sonnet-4-6`. The time goes into code execution and file creation. While the request runs, a Jupyter notebook marks the cell with `[*]`. Let the cell complete without interrupting it, and expect that very complex documents may take longer.